Priya, a high school physics tutor, has an interactive orbit explainer from Claude on her screen. One idea in it, equal areas swept in equal times, is still fuzzy to her. She notices a row of buttons under the drawing but fears that clicking one will wipe out what she has.

Nothing is lost by clicking. The buttons at the bottom of an inline visual, the graphic Claude builds inside its chat answer, send follow-up prompts. A click makes a second visual stream in below, built around that narrower question. The first visual stays, and she can scroll between them.

In an orbit visual Claude built, the buttons covered angular momentum, escape velocity and changing orbits. A follow-up of this kind reads: "Explain angular momentum conservation in orbits — why does the planet sweep equal areas in equal times?"